`~/.claude/projects/` is the default location of session transcripts in the Claude Agent SDK. If `CLAUDE_CONFIG_DIR` is set, the transcripts go into the `projects/` directory under that path instead. By default they sit on the container's filesystem, where they do not survive a container restart, a scale-down, or a move to a different node.